**`--plugin-dir` for a mod Claude wrote**

The `--plugin-dir` flag starts a Claude Code session with a plugin directory you point it to. It's the way to run a mod that Claude wrote once Claude Code has stopped asking whether to enable hot reloading, which happens after the question ends three times without an answer picked. Copy the mod's directory out of the mods folder first, then start a new session from your shell:

```
claude --plugin-dir ~/mods/git-branch
```